# Case study: an agent on Claude Fable 5.1 that picks its tools per turn

A team built a travel-planning agent on the Claude API with Claude Fable 5.1. Every request included a JSON schema for the final itinerary (structured outputs) and several strict tools, meaning tools with `strict: true`. To keep requests short, a router added or dropped tools from turn to turn. Two questions came up in testing.

**The schema never changed, so why was the cache invalidated?**
On Claude Fable 5.1, as on Claude Mythos Preview and the other models numbered 5.5 or lower, the API turns each schema into a grammar and caches the result. For a request that uses structured outputs and tool use together, the set of tools matters too: change it, and the grammar cache is invalidated. The router did that whenever it swapped a tool. The team removed the router and sent one fixed set of tools on every turn.

**Which failure handling belonged in the tool loop?**
An engineer had drafted handlers from Anthropic's guidance on a strict tool call that goes missing or is cut off, on a call that doesn't match, and on streaming strict tool calls. All three topics describe only models later than Claude 5.5, so the drafts were written for behavior that isn't described for Claude Fable 5.1. One handler watched for the `schema_enforcement_failed` stop reason, which Claude Fable 5.1 doesn't return.

Two items survived the cleanup. The troubleshooting advice to run tools only when `stop_reason` is `tool_use` holds for Claude 5.5 and earlier models as well. The strict tool use warning about when to run tool calls applies to all models. The loop now checks for `tool_use` before it runs any tool.